An engineer building a code-review bot saves each eval run's conversation with the tool activity nested inside the assistant's messages. He is about to write a conversion step and needs to know what file shape the eval report can read without one.

The built-in hillclimb adapter, the code that loads a run directory for the hillclimb report, reads `traces/<id>.json` directly as a `Turn[]` list. A `Turn` is a single transcript entry. The list is flat: every tool call is its own `{role: "tool_call", name, content}` entry, and every tool result is its own `{role: "tool_result", content}` entry. If his harness writes traces in this shape, no conversion is needed. For a case with id `pr-17`, the file `traces/pr-17.json` could contain:

```json
[
  {"role": "user", "content": "Review this change."},
  {"role": "tool_call", "name": "read_file", "content": "{\"path\": \"app.py\"}"},
  {"role": "tool_result", "content": "print(total)"},
  {"role": "assistant", "content": "`total` is undefined."}
]
```